A fintech's infrastructure tool merges company-wide Claude ceilings with per-team caps, joining rows by label text that might change. The Rate Limits API (Admin API) provides identifiers for this. Each entry from `/v1/organizations/workspaces/{workspace_id}/rate_limits` has `workspace_id`, `rate_limit_id`, `type`, `group`, `models` and `limits`. An example, with `limits` shortened:

```json
{
  "workspace_id": "wrkspc_01JwQvzr7rXLA5AGx3HKfFUJ",
  "rate_limit_id": "rlt_01NwFawrTvAijwqn8AjKVBPS",
  "type": "workspace_rate_limit",
  "group": {
    "type": "model_group",
    "id": "rlg_01Hq7YkP3mZ9dTwRx4cVbN2s",
    "display_name": "Claude Opus 5.5"
  },
  "models": ["claude-opus-5-5", "claude-opus-5-6"],
  "limits": [
    { "type": "requests_per_minute", "value": 1000,
      "org_limit": 4000, "source": { "type": "workspace" } }
  ]
}
```

In the matching example from `/v1/organizations/rate_limits`, the entry for this group has `id` `rlt_01NwFawrTvAijwqn8AjKVBPS` and the same `group.id`. The tool can join on `group.id`, which is identical in every organization and on every workspace override and never changes. The organization entry's own `id` differs per organization.